**Q: I've got `new BetaFallbackState()` in my PHP project using Claude. Must I attach it to each request, and would my Ruby colleague do the same thing?**

A: PHP gives you two routes. For the client-side refusal fallback middleware (beta), which retries refused Claude requests on backup models, the PHP SDK accepts the state either as the `fallbackState` request option or as the constructor's `state`. TypeScript also creates it with `new BetaFallbackState()` and passes it as the `fallbackState` request option. Ruby spells things differently, with `.new` and a snake_case key inside `request_options`:

```ruby
state = Anthropic::BetaFallbackState.new
# on the beta Create a Message call:
#   request_options: {fallback_state: state}
```

So your colleague writes `fallback_state`, and you write `fallbackState`.